**When a separate Claude Code CLI install is needed**

Because the `claude-agent-sdk` package already bundles the Claude Code command-line interface, installing that CLI globally through npm can usually be skipped. It becomes necessary only when a notebook's own prerequisites call for the separate install:

```
npm install -g @anthropic-ai/claude-code
```

The same opening setup step also asks for Node and for uv, which is installed this way:

```
curl -LsSf https://astral.sh/uv/install.sh | sh
```

These instructions form step 1 of "Getting Started" for the Claude Agent SDK recipes in Anthropic's claude-cookbooks repository.